**I removed my dev app from my own Zoom account as a test and expected some kind of notification, but nothing came. How does an app find out it was removed?**

Zoom reports removals by webhook, but your test app isn't eligible for it. According to the zoom-oauth skill in the partner-built Zoom plugin (anthropics/knowledge-work-plugins), when a user removes an app, Zoom sends a webhook with the event name `app_deauthorized` to the app's Deauthorization Notification Endpoint URL. The skill adds a condition: only public apps receive deauthorization webhooks, while private and dev apps do not. For a dev app, then, receiving nothing is the expected result.